The endpoint detection and response (EDR) sensor option, which is in beta, runs an organization's own EDR sensor inside the virtual machine (VM) on a user's computer. It is set up through the organization's device management (MDM) tool. For the new unified Claude experience on Enterprise plans (Chat and Cowork unified), it has a limit: the cloud sandbox isn't covered, because Anthropic manages that virtual machine.